**Q: Could you show a full example of an agent that runs workflows, delegates to specialists I've already built, and also consults an advisor model?**

All three settings sit side by side in one `multiagent` block of a Claude Managed Agents (beta) agent definition:

```json
{
  "multiagent": {
    "type": "multiagent_20261001",
    "workflows": {
      "type": "enabled",
      "predefined_agents": [{ "type": "agent", "id": "agent_01Lm4cV8yQ2tNs7XbKdR5h" }]
    },
    "subagents": {
      "type": "enabled",
      "predefined_agents": [
        { "type": "agent", "id": "agent_01J8XkN5uT3vHpLqRfWdY2" },
        { "type": "agent", "id": "agent_01HqR2k7vXbZ9mNpL3wYcT" }
      ]
    },
    "advisor": { "type": "enabled", "model": "claude-opus-5-6" }
  }
}
```

With this block, workflow runs can use one existing agent, the agent has two listed subagents to delegate to, and `claude-opus-5-6` serves as the advisor. Substitute your own agent IDs. Amazon Bedrock supports neither the `multiagent_20261001` type nor advisor models.